How long does the record of a session last when one Claude agent has coordinated several others in it? The transcript stays until you delete it, since these sessions are stateful resources. As for ZDR, only self-hosted Managed Agents under Legacy ZDR qualifies, and every other setup is ineligible. These retention terms apply to multiagent orchestration, a beta feature of Claude Managed Agents.